Tomás, a freelance developer, has built an add-on for Claude that helps bakeries plan their weekly orders. The files sit in a private repository on his own self-hosted Git server, and he wants strangers to be able to find and install his work from a listing.

The place for that listing is Anthropic's directory, and what he submits is a Claude plugin, a folder that packages skills, MCP connectors, commands, and agents. The directory reads plugins from repositories on github.com, so his self-hosted server won't serve as the plugin's home. Tomás creates a GitHub repository and pushes the plugin folder to it.

Visibility matters too. The repository must be public before the listing goes live, so if Tomás starts with a private GitHub repository, he has to make it public before that point.